`inference_geo`, the request parameter for the location of Claude's inference, works on the first-party Claude API, Claude Platform on AWS and Claude Models on Google Cloud (Anthropic managed), with Claude 4.6 or later models. It is not applicable on Amazon Bedrock, on Claude Models on Google Cloud (Google managed) or on Claude in Microsoft Foundry. The OpenAI SDK compatibility endpoint does not offer it either.